# Who reviews retained requests on Amazon Bedrock, with and without EFS

A platform that serves Claude to end customers through Amazon Bedrock has two arrangements for retained requests. Which one applies depends on whether the end customer uses Enterprise Frontier Safeguards (EFS).

With EFS on, retained prompts and responses sit in storage that the customer controls. Automated review looks for possible misuse, and a finding arrives in the bucket under `review-cases/` as a Case file that lists the flagged transcripts. The human work belongs to whoever holds the bucket, either the platform or the end customer. That party should read the transcripts, investigate, and answer within 7 calendar days of the Case's arrival. The answer is a file at `review-responses/CASE_ID.json`, named after the Case's ID. For a Case that turns out to be clean, it reads:

```json
{
  "schema_version": 1,
  "case_id": "<id from the Case file>",
  "submitted_at": "2026-12-17T19:12:40Z",
  "determination": "no_violation",
  "policy_categories": [],
  "verdicts": []
}
```

The format is closed: a seventh field causes the whole response to be dropped.

Without EFS, Amazon both stores and reviews the end customer's retained requests. An end customer moves to this arrangement on leaving EFS or losing approval. The platform first sends their requests without a project (the Bedrock project that isolated them under EFS), and only then disables the enrollment:

```bash
aws bedrock put-trusted-access-program-project-enrollment \
  --program-identifier anthropic-efs \
  --project-identifier "$PROJECT_ID" \
  --opt-in disabled \
  --region us-east-1
```

Once EFS is off, any request that still names the project can fail with a 400 error.